Installed apps created with Claude's "Install as app" feature, which converts artifacts into Mac and Windows apps, can send notifications or add items to the menu bar or system tray. The user chooses permissions separately for each app. On Team and Enterprise plans, admins have organization-wide control: they can turn app permissions and full access on or off for their organization.